Chain 5's headline metric in Anthropic's claude-for-manufacturing plugin is time from escape to alternate-source RFQ (request for quotation) issued, where an escape means nonconforming parts reached a customer. No single skill owns it; it is split into two consecutive segments. Detection and investigation runs from `escape_detected_at` to `determination_made_at`, owned by `ncr-writeup` for detection and containment and by `root-cause-capa` for investigation. The sourcing handoff runs from `determination_made_at` to `rfq_issued_at` and is owned by `supplier-quote-request`.